P1-P4 is the priority framework that Anthropic's Customer Support plugin uses for support tickets. It sits in the same skill as the plugin's taxonomy of ticket categories, its rules for routing and its detection of duplicates. Of the five skills bundled with the plugin, the one that contains all four of these elements is `ticket-triage`.